An MCP server has to be exposed over the public internet to be used with Claude Platform on AWS, since MCP tunnels are not currently available on it. Code written for OpenAI-compatible API endpoints finds no such endpoints there, and fast mode is missing as well. Two beta features, workload authorization grants and linked billing, are also on the list of what Claude Platform on AWS doesn't currently provide.